**I'm new to the IT role at our school district, and I keep hearing that teachers sign up for Claude on their own with their work email. We're setting up Claude for Teachers for everyone now. Is there any way to stop those one-off accounts?**

There is. In Organization settings, admins of a Claude for Teachers school or district organization can verify their email domains and block personal Claude accounts on them. To verify, add the district's email domain, publish the DNS TXT record shown on the page, and click Verify. Then turn on Restrict organization creation so that district emails can't create personal Claude accounts. Accounts that already exist on your domain are handled separately, through "Migrate accounts," which opens a 30-day window. An account whose owner does nothing closes at the deadline and is deleted with its data, so ask teachers to export first.